**Keeping thinking text out of a response without breaking the conversation**

An application calling Claude through the beta Messages API can have thinking content redacted from the response while still receiving a signature that preserves multi-turn continuity. The value that does this is `omitted`. To get thinking back in the normal way, choose `summarized`; `updates` and `titles` are also accepted. All four are values of `display`, a field offered on the `adaptive` and `enabled` types of the `thinking` parameter. Left unset, it takes a default that varies from model to model.

```json
"thinking": {"type": "enabled", "budget_tokens": 2048, "display": "omitted"}
```